**Q: How do I launch the finished Deal Desk app locally?**

For the Deal Desk `solution/` app, the finished reference in Anthropic's cwc-workshops repository (`production-ready-agent`), install dependencies and start the dev server with `bun`, then open the app on port 3000:

```bash
bun install && bun dev
# open http://localhost:3000
```

Setup is covered in the workshop's root README. Its prerequisites include an Anthropic API key with the Managed Agents beta enabled and the `ant` CLI. The provisioning scripts in `bin/` call the Claude Managed Agents API once and write IDs into `.env`, which both the `starter/` and `solution/` apps read.